# The life of a Claude Tag Bundle credential

A Bundle credential in the Claude Tag beta organization API is a secret, tied to hosts and paths, that Claude Tag adds to requests from sessions using the Bundle. Its life has five stages.

**Creation.** A `POST` to `/v1/organizations/claude_tag/bundles/{bundle_id}/credentials` stores it. The secret is not tried against the service at this point. If the request times out or fails with a 5xx, sending it again is permitted, and a 409 on the repeat means that the credential was stored.

**Use.** Sessions that use the Bundle can reach the credential's hosts and paths with any HTTP method, and Claude Tag attaches the credential to those requests. In an Anthropic-hosted environment, Claude's fetch tool is excluded, as are API requests and Git operations on GitHub.

**Inspection.** List Bundle Credentials returns the Bundle's credentials newest first by `created_at`, and Get Bundle Credential returns a single one. The secret appears in neither response, and no other response returns it.

**Change.** A `POST` to `/v1/organizations/claude_tag/bundles/{bundle_id}/credentials/{credential_id}` edits the credential, and its identifier stays the same. Omitted fields keep their values, and the refusal of any one field means that nothing is stored. The secret has to be sent when the edit changes a setting in `auth` or lets the credential match requests it did not match before. A credential with `read_only` set to true is changed in claude.ai.

**Deletion.** A `DELETE` on that same path removes the credential and the host access it gave, and within about a minute Claude Tag stops sending it. Deletion is irreversible, and it does not revoke the secret at the service.